**Tasks named for the Cashfree connector**

The Cashfree connector, which links Claude with Cashfree, has a Claude marketplace listing that gives four examples of what Claude can handle through it: tracking live payment flows, debugging transactions, managing settlements and analyzing business performance. The listing says that Claude becomes a "unified AI-powered Cashfree assistant for every payments-related task."